**Design note: the account lifecycle under Sign in with Claude**

An app that offers Sign in with Claude, currently a Beta Service, has decisions to make at creation, during use, and at closure of each account.

*Creation.* Section 2 of Anthropic's Linked Identity Terms requires a privacy policy that covers Sign-In Data, such as the user's name and email address. The user must be shown that policy and the app's own terms before the account is created. Creation also shouldn't be a side effect of an upsert keyed on email, which is not allowed. An authentication library may link by email address only if it follows all the rules of the account-linking step.

*Use.* Each account needs a second way to log in. Some members of Claude Enterprise organizations can't sign in with Claude, and this can apply to people who originally registered that way.

*Adding Claude later.* A user who already has a login can attach Claude to it, but a plain link is unsafe for that. An attacker can get the browser logged in to the wrong account, for example through an emailed sign-in link, and linking at that moment would route the user's future sign-ins there. The flow therefore begins from a `POST` form with a cross-site request forgery (CSRF) token tied to the session. The form displays the account's verified email address and can't be framed by other sites.

*Deletion on Claude's side.* When someone deletes their Claude account, Anthropic sends the app no notification. Signing in with Claude stops working for them, and what happens to their account in the product is the app's choice.

*Closure on the app's side.* Sign-In Data must be deleted within 30 days after the user's account with the app closes or at the user's request, unless law requires keeping it.